**`BetaToolUseBlock` and the prefixed group of types**

`BetaToolUseBlock` is the tool-use block of a beta Claude API response in the Anthropic C# SDK, and its name follows the rule for message and block types in `Anthropic.Models.Beta.Messages` (version 13.1.0): they begin with `Beta`. The same rule gives `BetaMessage`, `BetaUserMessageParam` and every block param type, meaning the block types used in requests. The rule does not cover the whole namespace, where `MessageCreateParams` is one of several names without a prefix.

```csharp
BetaMessage resp = await client.Beta.Messages.Create(betaParams);
foreach (BetaContentBlock block in resp.Content)
{
    if (block.TryPickToolUse(out BetaToolUseBlock? tu)) { /* tool call */ }
}
```